A product manager for an online art school wants teachers to draw on top of shared content during mobile lessons. Before she puts the feature on the roadmap, she asks her engineer whether the relevant part of the video toolkit is safe to build on.

The engineer finds a caution in the React Native Video SDK troubleshooting notes of the partner-built Zoom plugin, kept in the anthropics/knowledge-work-plugins repository. Those notes report that the crawled reference marks deprecation signals on the annotation helper type and class pages. They recommend treating annotation helper APIs as version-sensitive and verifying current support before adopting them for a new feature. The notes report deprecation signals and don't say that the APIs have been removed, so the engineer's next step is to confirm current support and give the manager an answer based on that check.